The dreaming pipeline in Claude Managed Agents (research preview on the Claude API) is a synthesis pass over a dream's inputs, which are a memory store and past sessions. It is not an editor applied to the store's text. For that reason, `instructions` aimed at specific lines, such as "change sentence X to Y" or "fix the count in section Z," generally produce no change. Make targeted edits to individual memories with the Memory Stores API, directly on the dream's output store.